# Review comments on a Claude Enterprise scaling plan

An IT lead drafted a plan for the period after the company's initial Claude Enterprise deployment. A reviewer left these comments.

> **Draft:** "Launch is complete, so the project closes next week."

Initial deployment is followed by Phase 4, Scaling Adoption. That phase is about expanding usage, building internal ownership and demonstrating sustained value across the organization. Please add it to the plan.

> **Draft:** "Send leadership one spreadsheet of usage numbers at year end."

Two changes are needed here. Put qualitative examples beside the figures, such as short case studies in which team leads illustrate real impact. Then replace the single report with a regular cadence, for example quarterly business reviews, so that stakeholders stay informed.

> **Draft:** "Governance settings were chosen at launch and need no further work."

Governance should be revisited as usage grows. Schedule a review of data retention policies, audit log cadences and project visibility defaults. The plan also expects many more users, so configure usage guardrails to manage consumption.

> **Draft:** "Turn on IP allowlisting so staff can't open other Claude organizations from the office network."

This names the wrong control. IP allowlisting limits Claude to approved IP ranges. The feature that prevents users from accessing unauthorized Claude organizations from the company's network is Tenant Restrictions. Rewrite the line to use Tenant Restrictions, and keep IP allowlisting as a separate item if limiting access by address range is also a goal.